Offering Claude a tool during a streamed request takes one extra argument in PHP. A shop's support script with its tool definitions stored in `$tools` calls `$client->messages->createStream()` as it would for plain text and adds them under the name `tools`. This named-argument form works in the Anthropic PHP SDK from v0.5.0.

```php
$stream = $client->messages->createStream(
    model: 'claude-opus-5-6',
    maxTokens: 64000,
    tools: $tools,
    messages: [['role' => 'user', 'content' => 'Is item B-200 in stock?']],
);
```